**Case matters when tools are identified by name**

Two tool names that differ only in capitalization count as different names in the lists that exclude or include tool results as sources of fetchable URLs, because matching is exact. In the `anthropic_beta_agents` data source of the Anthropic Terraform provider, those are the `tools` lists of the `except` and `only` variants of `web_fetch.url_sources.server_tool_results`. An entry in either list identifies its tool through one read-only String attribute and has no others. That attribute is `name`.

```
server_tool_results.except.tools  ->  name (String)
server_tool_results.only.tools    ->  name (String)
```